A hard-coded array in a spreadsheet add-in lists the Claude models that may be given a processing location. The add-in is about to support more than one platform, and its developer assumes that the array can be reused everywhere.

One array won't do. Data residency, set with `inference_geo` to choose where model inference runs, is available on select models, and the selection varies by platform:

* **Claude API (first-party):** the longest list, with Claude Fable 5.2, 5.1 and 5; Mythos 5.2, 5.1, 5 and Mythos Preview; Opus 5.6, 5.5, 5, 4.8, 4.7 and 4.6; Sonnet 5.6, 5.5, 5 and 4.6; and Haiku 5.5.
* **Claude Models on Google Cloud (Anthropic managed):** the same list without Claude Mythos Preview.
* **Claude Platform on AWS:** the same list without any Mythos model.

Older models, from before Claude 4.6, belong on none of the lists and return a 400 error when `inference_geo` is included.